**Postmortem: essay scores that a Claude Python SDK job saved as `{}`**

**Summary.** A grading job asked Claude for a score per rubric criterion and stored an empty object for every essay. No call raised an error.

**Setup.** The job used structured outputs, the Claude API feature that holds a response to a JSON schema. It called `client.messages.parse()`, the recommended method, which validates each response against the schema automatically. The schema came from this Pydantic model:

```python
class Grade(BaseModel):
    summary: str
    scores: dict[str, float]
```

**Cause.** The Python SDK sends a dictionary field such as `dict[str, float]` as an object with no keys, so the field comes back as `{}` and nothing reports a failure. A Zod `z.record()` field in the TypeScript SDK does the same.

**Why the team expected otherwise.** The engineers knew that the Python and TypeScript SDKs adapt Pydantic models and Zod schemas: a constraint that the API doesn't support is removed from the outgoing schema and validated client-side. (A raw schema in `output_config` gets no such handling and is sent unchanged.) They assumed that dictionary fields would also keep working through the SDK.

**Fix.** Two shapes work. When the criteria are fixed, name each key as its own field. When they differ between rubrics, use an array of `{key, value}` items, which is what the job adopted:

```python
class Score(BaseModel):
    key: str
    value: float

class Grade(BaseModel):
    summary: str
    scores: list[Score]
```

**Follow-up.** The team searched its other Pydantic models and Zod schemas for dictionary fields used with structured outputs.